Part 1 of the privacy-legal plugin's cold-start interview, in Anthropic's claude-for-legal repository, is titled "What kind of privacy shop is this?" and takes 2-3 minutes. It opens by asking what the company does. The skill calls this the single most important context, since the playbooks of a SaaS vendor, a hardware distributor and a services firm are completely different. The user may paste a link to the company website, "about" page, Wikipedia article or latest 10-K, or give one sentence on what is sold, to whom, and how (direct sales, channel, marketplace or subscription).